Claude Duet for Mac can't yet look up people in the Mac's contacts. The app, available on Pro, Max, Ultra, and Team plans and on Enterprise plans in the private beta, does work with other things on the Mac, such as folders that the user adds in Settings > This Mac, but contact lookup is not among them yet.